A machine learning engineer runs her code on a remote server and works on it through an SSH session in Claude Desktop's Code tab. She used to keep a separate terminal open for commands, hunt for files again in her editor, and copy plots to her laptop to view them.

Two releases trimmed that routine. Claude Desktop v1.15962.0 (2026-06-25) added "Open in VS Code", "Open in Cursor", and similar actions to SSH sessions, in the file panel, file tree, plan panel, titlebar, and sidebar. She could pick "Open in VS Code" from the file tree rather than navigate there again.

Five days later, v1.17377.1 (2026-06-30) added an integrated terminal pane for SSH sessions and inline image previews in the transcript, so commands and plots stayed in the same window as the conversation.